**Reading transcripts of Claude's work in Slack**

A reviewer looking for the record of what Claude did in Slack won't find it in an organization data export, which contains neither Claude Tag's session transcripts nor its memory notes. Programmatic access exists under two conditions: the organization is on the Enterprise plan, and it has the relevant API turned on. With both met, Claude Tag sessions can be listed and their transcripts read through the Compliance API.